A release engineer spends much of her week pulling in fixes from the open-source projects her company depends on, then checking that nothing broke. She wants to know how much of this a model could handle.

Anthropic's article "Preparing your security program for AI-accelerated offense" covers this under the heading "AI upgrade automation." It says frontier models are increasingly capable of generating patches to include alongside vulnerability reports. When the report is clear and thorough, perhaps even with a proof-of-concept, the model can directly test the patch to confirm that the exploit path is closed.

Her routine upgrade work is covered as well. According to Anthropic, the model can automate the process of accepting the upstream patch, meaning the fix released by the dependency's own project, and validate that the upgrade doesn't break tests or internal systems.